Dropping thinking blocks, the Messages API opt-in that avoids a preserved thinking error, can significantly increase output tokens. It is meant as a stopgap while an integration is updated, not as a long-term setting. The error it avoids arises when context before Claude's encrypted reasoning records is modified. That check runs for all accounts on Claude Fable 5.2 and Claude Mythos 5.2, and for accounts created on or after August 31, 2026 (00:00 UTC) on Claude Fable 5.1, Claude Opus 5.5, Claude Sonnet 5.5, and Claude Haiku 5.5.